**Timeline of one run of the reg-gap-analysis skill**

This sequence follows a regulatory change through the reg-gap-analysis skill, found in the privacy-legal plugin of Anthropic's claude-for-legal repository.

**Before the run.** Privacy impact assessments (PIAs) generated with the plugin may already have flagged inconsistencies in the privacy policy. Those findings feed the analysis as known gaps.

**The trigger.** On its own the skill does not watch for change; a person has to point it at a regulation. With the regulatory-legal plugin installed, that plugin watches feeds and starts the analysis automatically when something changes.

**Scoping.** To find the delta, the part that is new relative to existing compliance, the regulation is matched against six rough categories:

- Cross-border transfer regime, with adequacy, mechanism and assessment requirements
- Breach-notification regime, either standalone or embedded in a broader law
- Data broker / ad-tech regime, dealing with registration, opt-out and deletion mechanisms
- AI-specific regime, which asks for transparency, impact assessments or governance around automated decision-making
- Sector-specific overlay, for areas including employment, education, children, finance and health
- Baseline data-protection / privacy law, reaching broadly across a jurisdiction's personal data practices

**Saving the result.** The analysis is stored as a markdown document with a date. A finding of "no gaps, we're compliant" does not cancel this step, since the document later shows that the team examined the question.

**After the run.** The remediation plan table inside the document serves as a tracker, and its status entries are updated as each item closes.